Halfway through a long conversation with his research assistant agent, a graduate student gets a tidier set of memories back from a consolidation run. He looks for a way to switch the open conversation over to them and finds none.

Claude Managed Agents has no such switch. A memory store, the persistent filesystem that an agent reads and writes across sessions, attaches at session-create time, and there is no in-place swap on a running session. Anthropic's "Agents that remember" workshop (Code with Claude 2026) therefore defines "replace" as creating the next session pointed at the new store. The student starts a fresh session and attaches the store that his dream (the consolidation job) produced instead of the old one. In the CLI, the new ID goes into the `memory_store_id` field of the `--resource` object passed to `ant beta:sessions create`. In the Console, he selects the new store while creating the session.